**Q: What does `"blocked"` actually do in a Claude Desktop `toolPolicy`? Does it just auto-deny the prompt?**

It goes further than denying a prompt. In Claude Desktop on 3P, `toolPolicy` is the per-tool setting on a `managedMcpServers` entry, and the value `"blocked"` removes the tool from Claude's session altogether. Users who open connector settings see the tool shown as blocked by their organization.

```json
"toolPolicy": { "delete_record": "blocked" }
```

Here `delete_record` stands for a tool's name as the server lists it. If the tool should remain available but need approval on each call that Claude makes, use `"ask"` instead. A user's own grant can't restore a blocked tool, because managed policies take precedence over user grants.